`audit-xls`, the spreadsheet-auditing skill in the earnings-reviewer plugin of Anthropic's anthropics/financial-services repository, runs at one of three scopes. The **selection** scope covers just the currently selected range, and **sheet** covers only the current active sheet. The **model** scope takes in the whole workbook and adds financial-model integrity checks: balance sheet balance, cash tie-out, roll-forwards and logic sanity. The skill instructs Claude to use a scope the user has already given and to ask for one otherwise.